**How do the agents in anthropics/commerce-agents find their skills? I can't tell which code reads them in.**

The code that reads them is `SkillRegistry`, found in the `skills.py` module of the `commerce_common` package in Anthropic's anthropics/commerce-agents repository. `SkillRegistry` has two duties. It loads `SKILL.md` directories, and it renders the prompt index. Skills are one of the things that define each agent in this repository, along with the prompt, tool contracts and gates. The loading mechanism sits in `commerce_common` because that package holds what both the shopping agent and the merchant agent build on, with one module per mechanism.